A newly hired in-house lawyer at a hotel group opens a matter folder and finds two files that both list dated items. He wonders whether they duplicate each other and should be combined.

They are kept apart on purpose. In the in-house `--matter` mode of the /chronology skill, from the litigation-legal plugin in Anthropic's GitHub repository anthropics/claude-for-legal, the two files have different jobs. `history.md` is counsel's running log: decisions, updates, procedural milestones and internal strategy notes. `chronology.md` is the advocacy-facing timeline of facts, meaning the dated events of the dispute that feed work such as a brief's statement of facts. Some items can appear in both, and the skill states the relationship plainly: "They overlap but don't merge." He should leave both files in place and use each for its own purpose.